`/performance-review` is a command in the Adspirer Social Ads plugin for Claude. It produces a scorecard for the user's Meta (Facebook and Instagram) and TikTok campaigns, compared with the previous period. The scorecard is read-only, and it comes with the top problems and the next actions.